# Worked example: reading the result of a service account update

An administrator updates the description of `ci-deploy-bot`, a service account (a named non-human identity within an organization), through the Claude API. The account's ID goes in the path and the new text goes in the body, sent with an OAuth access token that has the `org:admin` scope:

```
POST /v1/organizations/service_accounts/svac_01SDCCSbTxrXDpWc1phhtcfK

{"description": "description"}
```

**On success.** Status 200 comes with a `ServiceAccount` object. The sample below uses placeholder values to show the shape:

```json
{
  "id": "svac_01SDCCSbTxrXDpWc1phhtcfK",
  "archived_at": "2019-12-27T18:11:19.117Z",
  "archived_by_actor_id": "archived_by_actor_id",
  "created_at": "2024-10-30T23:58:27.427722Z",
  "created_by_actor_id": "created_by_actor_id",
  "description": "description",
  "name": "ci-deploy-bot",
  "organization_role": "admin",
  "type": "service_account",
  "updated_at": "2024-10-30T23:58:27.427722Z",
  "updated_by_actor_id": "updated_by_actor_id"
}
```

The administrator confirms three things. The `id` matches the ID in the path. The `description` holds the text that was sent. The `organization_role` has its earlier value, because the body left that parameter out. The `name` needs no check, since an update can alter only the description and the role. The object also reports `type` as `"service_account"` and pairs each of its three timestamps (created, updated and archived) with an actor ID field.

**On failure.** The administrator's script reads the HTTP status and then `error.details.error_code` from the response body. One code is listed for Update Service Account: `sandbox_egress_restricted`, which arrives with HTTP status 403. The script also needs a fallback branch, because the general HTTP errors can be returned by any method, including this one.